**Q: What's the underlying argument for using groups of agents instead of relying on one capable agent?**

Anthropic's guide to building effective AI agents frames it as a threshold. Its key insight is that intelligence reaches a point where "multi-agent systems become a vital way to scale performance," because "groups of agents can accomplish far more" than individuals. The guide compares this to human organizations, where groups achieve more than individual people do. A multi-agent system here means several specialized agents that split a task among themselves and have their results combined. The guide offers this reasoning alongside internal Anthropic research showing multi-agent systems outperforming single-agent ones by 90.2% on complex tasks that pursue multiple independent directions simultaneously.